`stockout_velocity` and `sizing_velocity` are the two planning rates in the inventory-planner skill of Anthropic's small-business plugin, and the skill says they must not be mixed up. Each is built from an item's 7-day and 28-day rates, which are units sold per day over those windows.

```
stockout_velocity = the higher of the 7-day and 28-day rates
sizing_velocity   = the 28-day rate
```

The first is used for days of cover and the stockout date. The second is used for the reorder quantity.